"Prompting Claude Fable 5.1" is the Anthropic guide that describes how prompting Claude Fable 5.1 differs from prompting Claude Fable 5. Claude Mythos 5.1 shares the same guide. Its topics are effort levels, finishing long tasks, user-facing progress updates, passing thinking blocks back unchanged, tool-call batching in agent loops, search triggering at low effort, formatting, and writing density.